A restaurant-reservation bot clicks through booking pages for its users. Its click handler always reads `x` and `y`, and it fails whenever Claude identifies a button by a label such as `ref_2`.

The `left_click` member of the browser use tool (`browser_toolset_20260801`) on the Claude API takes a `target` in one of two forms. One is an element reference obtained from `read_page` or `find`, such as `{ "type": "ref", "ref": "ref_3" }`. The other is a viewport coordinate with `x` and `y`. The executor, the application code that drives the browser, has to support both. This Python stub shows the branch:

```python
def click(target):
    if target["type"] == "ref":
        return f"clicked {target['ref']}"
    return f"clicked at ({target['x']}, {target['y']})"
```

A working version replaces each return with a real click in the bot's browser automation, followed by a text result.